Code that parses the result of a plugin marketplace archive check reads the verdict from `valid`, the number of declared plugins from `total_plugin_count`, per-plugin problems from `plugin_errors` and `plugin_warnings`, a failure to validate anything from `manifest_error` and `manifest_error_code`, and Git details from `commit_sha` and `ref`. The remaining field, `type`, names the object `"plugin_marketplace_validation_report"`. This JSON is the 200 response of Validate Plugin Marketplace Archive (`POST /v1/organizations/plugin_marketplaces/validate_archive`), and it cannot be fetched again afterwards. Only Claude Enterprise organizations have this Plugins API; Claude Platform (Claude Console) and HIPAA-readiness organizations are excluded.